`@JsonProperty`, a Jackson Databind annotation, serves two purposes on classes that the Claude Java SDK turns into structured outputs JSON schemas. First, it includes a non-`public` field or getter, which the SDK would otherwise leave out. Second, it marks a getter method whose name does not follow the convention seen in `getMyValue()`.

```java
static class Track {
    @JsonProperty
    private String title;

    private int seconds;

    @JsonProperty
    public int length() { return seconds; }
}
```

The annotation on `title` shows the first use, and the one on `length()` shows the second.